A rubric, the required scoring document for a Claude Managed Agents outcome (beta), can be derived from an example when you don't have one yet. Give Claude an artifact known to be good, ask it to analyze what makes the content good, and convert that analysis into rubric criteria. The results are often better than those from criteria written with no example as a starting point.